# Handoff memo: adding our orders server to the test tunnel

You are inheriting a working copy of the local quickstart for MCP tunnels on Claude Platform. The feature is in research preview, and it lets Claude call an MCP server that listens on no public port. The stack currently serves only the sample server. Your job is to add our own, which this memo calls `orders-mcp` and assumes listens on port 8000.

**Make it reachable.** Define `orders-mcp` as a service in `docker-compose.yaml`. Running it separately on the same Docker network also works.

**Give it a route.** Each key under `routes` in `config/mcp-proxy.yaml` is a subdomain name, and each value is the URL of the upstream MCP server. The existing `echo` entry forwards to the sample `hello-mcp` container on port 9000. Add a second line:

```yaml
routes:
  echo: http://hello-mcp:9000
  orders: http://orders-mcp:8000
```

**Restart the proxy.**

```bash
docker compose restart mcp-proxy
```

**Attach it in the Claude Console.** On the Sessions page (`platform.claude.com/sessions`), click **Create session** and choose **Create new agent** in the **Agent** dropdown. Under **MCP servers**, click **MCP server**, select the tunnel, and fill in **Subdomain** and **Path**. The sample used `echo` and `mcp`, and ours uses the subdomain `orders`. Pick an environment, note any warning that it blocks MCP servers, and click **Create session**.

**Plan for production separately.** This stack is meant for local testing. If we run on Kubernetes, Deploy with Helm brings automatic credential management. If we stay on one machine, Deploy with Docker Compose is the hardened single-host option, and it works with or without programmatic access.